The chat endpoint of a pet-supply site receives a customer's message, and the programmer writing it must stream an answer to the browser and then record what was learned about the customer.

With `ShoppingAgent` from Anthropic's commerce-agents repository, the host application keeps one `ShoppingSessionState()` per session, which holds provenance and cart state. It creates a `ShoppingSessionContext` with the session and user ids, iterates over `stream_turn`, and passes each event through `to_sse` from `commerce_common.streaming`.

```python
from commerce_common.streaming import to_sse
from shopping_agent import ShoppingSessionContext, ShoppingSessionState

state = ShoppingSessionState()
session = ShoppingSessionContext(session_id=sid, user_id=uid)
async for event in agent.stream_turn(messages, session, state):
    send(to_sse(event))
await agent.update_memory(messages, session)
```

Here `agent` is the constructed `ShoppingAgent` and `messages` is the conversation so far. The `update_memory` call comes after the reply, and its extraction runs on `memory_model`.